A recipe-planning startup has two codebases that need Claude. A Python backend runs both simple one-off scripts and an asynchronous web service, and a set of TypeScript tools runs partly on Bun and partly on Deno. The founder needs the exact packages to add.

For Python, Anthropic's official SDK is the `anthropic` package on PyPI, latest version `2.25.0`. It offers both sync and async clients, so the scripts can use the synchronous one and the web service the asynchronous one, and it provides Pydantic models. For TypeScript, the SDK is `@anthropic-ai/sdk` on npm, latest version `1.25.0`. It supports Node.js, Deno, Bun and browsers, so one package serves both of the startup's runtimes. Both are general-purpose Messages API clients for the Claude API, with built-in streaming, retries and error handling.